An async Python backend grades student essays with Claude, and the school's network gateway looks for the key only in `X-Api-Key`. The developers have no access to the gateway's settings, and `anthropic` 2.0.0 (Claude API version `2026-10-21`) sends the key as `Authorization: Bearer <key>`.

An `auth` function on the HTTP client moves the key back. It runs on every request the client sends, retries included. The function confirms that `Authorization` carries this key, deletes that header, and sets `X-Api-Key`:

```python
import httpx2
from anthropic import Anthropic, DefaultHttpxClient


def send_x_api_key(request: httpx2.Request) -> httpx2.Request:
    if request.headers.get("Authorization") == f"Bearer {api_key}":
        del request.headers["Authorization"]
        request.headers["X-Api-Key"] = api_key
    return request


client = Anthropic(api_key=api_key, http_client=DefaultHttpxClient(auth=send_x_api_key))
```

That example builds the synchronous client. For the async backend, give `AsyncAnthropic` the very same function through `http_client=DefaultAsyncHttpxClient(auth=send_x_api_key)`.